# Worked example: reading four entries in Claude Desktop's migration status file

An administrator is moving Claude Desktop from a cloud provider setup, Claude (third-party), to Claude Enterprise and collects `history-import-status.json`, the status file written by Claude Desktop 4.16336.0 and later. Four users' entries for the organization follow.

**Ana: `state` is `complete`, `gaps` lists `plugins` and `memory`.** Every step that applies on her computer has run. A gap marks a step that found something and couldn't bring all of it, such as a plugin that Claude failed to install. The `memory` gap means part of her memory remains only in the Claude (third-party) data.

**Ben: `state` is `in_progress`, `pending` lists `skills` and `extensions`.** Those two steps haven't run. Both `pending` and `gaps` use Claude's step names, which also include `sessions`, `projects` and `scheduledTasks`.

**Chen: `state` is `nothing_to_copy`, `reason` is `no_third_party_sessions`.** His Claude (third-party) folder exists but holds no chats or sessions that Claude offers to migrate, so steps left in `pending` won't run. Other reasons describe the folder itself: `no_third_party_profile` (the user account has none), `third_party_profile_removed` (it was removed after the migration began) and `third_party_profile_not_recognized` (Claude can't confirm that it belongs to Claude (third-party)).

**Dita: `state` is `unknown`, `reason` is `import_record_unreadable`.** Claude can't read its own record and has halted her migration. The administrator asks the Anthropic account team.

A week later Ana adds some left-behind items through **Settings > Privacy > Import**. Her `gaps` list stays as it was, because Claude doesn't clear a step after a manual import. Had `gaps` been `null`, an earlier release would have started her migration without recording gaps.